**`tool_result` blocks as the home for untrusted content**

`tool_result` blocks are where untrusted material should stay in a Claude API request. Tool output frequently originates from places the developer does not control, including webpages, inbound email, user uploads and third-party APIs. An attacker able to influence such content might plant instructions that try to redirect Claude, an attack called indirect prompt injection. Copying that content into a `system` prompt or a plain user `text` block should be avoided.

```json
{
  "role": "user",
  "content": [
    { "type": "tool_result", "tool_use_id": "toolu_01", "content": "Text of the fetched webpage" }
  ]
}
```